**Q: What do ✓, ⚪ and ✗ mean in the law-student plugin's integration report?**

They are the three statuses that the cold-start-interview skill of the law-student plugin (Anthropic's claude-for-legal repository) has Claude give each integration. The report follows this form:

```
- ✓ [Integration] — connected (tested)
- ⚪ [Integration] — configured but not verified. Open your MCP settings to confirm.
- ✗ [Integration] — not found. [Feature] will fall back to [manual alternative]. [How to connect.]
```

A ✓ requires a successful test call. The ⚪ mark applies when a connector is configured but cannot be probed, so you are prompted to check your MCP settings. An ✗ means the integration was not found, and it comes with the manual fallback and instructions for connecting.